Should a marathon-training coach app cut Claude's old reasoning out of the chat before each request? Its developer has a regex half written and wants to know whether to finish it.

The regex isn't needed. When thinking blocks, the pieces of a response that hold Claude's reasoning, are sent back to the Claude API, the model decides which stay in context. Each model has one of two defaults. Some, such as Claude Sonnet 5.6, keep thinking from all earlier turns. Others, such as Claude Haiku 4.5, keep only the turn in progress. Nothing has to be removed by hand in either case. If the coach app wants different behavior from its model's default, thinking block clearing changes it in either direction, toward keeping more or keeping less, and clearing applies to progress updates as well.